A public library's reading-recommendation assistant, built on the Claude API, has been through three prompt experiments. The developer's own export script lists them in whatever order the folders come back, and the eval report now compares everything against the wrong starting point and crowns an abandoned attempt.

In a hillclimb/v2 `state.json`, the JSON file from which the renderer produces `report.html`, position in the `variants` array carries meaning. The first entry is treated as the baseline. The winner is whichever variant id appears in `summary.best_variant`, and the last entry is assumed only when that field is absent. The fix is to put the original first and name the winner:

```json
{
  "variants": [{ "id": "baseline" }, { "id": "v1" }, { "id": "v2" }, { "id": "v3" }],
  "summary": { "best_variant": "v1" }
}
```

Without that `summary` line, `v3` would be taken as the winner.